An administrator who once blocked an MCP server called `memory` in a third-party (3P) Claude Desktop deployment may find Claude's memory switched off outside Code after v19.9903.0 (2026-12-10). That release gave the existing entry this additional effect. For anyone who wants memory off outside Code on purpose, the method is to list `mcp__memory` in `disabledBuiltinTools`.